To avoid creating more infrastructure, a developer at a solar-proposal software company wants to reuse the busiest AWS account for a new no-retention tier on Amazon Bedrock. A colleague points out that this account already serves customers with Enterprise Frontier Safeguards.

That rules the account out. When you set up zero data retention (ZDR) for end customers on Amazon Bedrock, an account that already serves end customers with Enterprise Frontier Safeguards should not be the ZDR account, so the developer picks a different one.

A related caution applies near the end of the setup, where the account's retention mode is set to `none` so that Bedrock blocks models that would store requests or responses. If the account, or a project in it, was set up for Enterprise Frontier Safeguards, ask the Anthropic account team before changing its mode.